A Postgres database that comes up a few seconds late stopped failing the Claude apps gateway's boot in Claude Code 2.1.274, because the gateway now makes up to three attempts at the first connection before it exits. When the database cannot be reached, the startup error names `store.postgres_url` along with the timeout in effect. Operators who need longer than the 5-second default connect timeout can raise it with the config key that release introduced, `store.connect_timeout_seconds`.